Kofi, a web developer, renamed his site folder and clicked **Keep connected** when Claude Desktop on macOS 14 asked about it. Two things then surprised him. The permission to delete files that he had granted earlier was gone, and a second cloud session that uses the same folder showed him the question again.

Both results are expected. **Keep connected** lets Claude read and modify files at the folder's new location and run commands that access it. That answer applies only to the session that tried to use the folder.

Permission to delete files doesn't carry over to the new location. Any other session that uses the folder isn't changed by his click, and each one asks separately. If Kofi has three sessions working in the renamed folder, answering once reconnects only one of them.